Mistyping a subcommand, as in `claude udpate`, draws the reply "Did you mean `claude update`?" from Claude Code 2.1.111 onward, because that release added a closest-match suggestion for near-miss typos. A filename such as `fix-auth-race-snug-otter.md` shows another change in the release. Purely random words gave way to naming drawn from the user's prompt for Claude Code's plan files.